When Claude Enterprise members ask for a higher spend limit, an admin can work through the queue programmatically. Listing is done with `GET /v1/organizations/spend_limit_increase_requests`, and a single request is read with `GET /v1/organizations/spend_limit_increase_requests/{id}`; the listing comes with the context for deciding. Saying yes is `POST /v1/organizations/spend_limit_increase_requests/{id}/approve`, and saying no is `POST /v1/organizations/spend_limit_increase_requests/{id}/deny`. These four calls make up the spend limit increase requests resource of the Spend Limits API.